How many searches a request needs depends on its scope. Asking Claude's web search tool for one current statistic typically takes 1–3 searches, while asking for a side-by-side review of several organizations can take 10 or more. An application built for broad research needs a higher cap than one built for quick lookups, or Claude may reach the limit before the research is finished. In the Claude Messages API, that cap is `max_uses` on the web search tool, and it applies to a single turn.